`_meta.io.modelcontextprotocol/*` fields hold the protocol version, the per-request capabilities, and the optional client identity of a request in the Model Context Protocol (MCP) stdio transport, specification version 2026-07-28. The method name and arguments stay where JSON-RPC puts them. The stdio transport has no header layer, so all request metadata is carried inline in the JSON-RPC message body.